All of Claude's replies run together on one line in a Go terminal tool that a vineyard uses to plan harvest crews. The developer needs to tell kinds of live events apart and to break the line when a message ends.

The Go SDK's streaming tool runner (beta) executes tools automatically and is created with `client.Beta.Messages.NewToolRunnerStreaming`. Its reading pattern is two ranges, each with an error check, plus type switches on `AsAny()`:

```go
for events, err := range runner.AllStreaming(ctx) {
	if err != nil {
		log.Fatal(err)
	}
	for event, err := range events {
		if err != nil {
			log.Fatal(err)
		}
		switch eventVariant := event.AsAny().(type) {
		case anthropic.BetaRawContentBlockDeltaEvent:
			switch deltaVariant := eventVariant.Delta.AsAny().(type) {
			case anthropic.BetaTextDelta:
				fmt.Print(deltaVariant.Text)
			}
		case anthropic.BetaRawMessageStopEvent:
			fmt.Println()
		}
	}
}
```

The outer range delivers one API call's events at a time. The first switch separates delta events from `anthropic.BetaRawMessageStopEvent`, which is where the newline belongs, and the second inspects the delta itself.